**Claude Code is offering API credits. What happens if I accept?**

*I reached my limit and Claude Code asked if I'd like to continue with API credits. I'm on a tight budget. Is that included in my Pro price?*

It's not included. If you choose API credits through Claude Code, that usage is billed at standard API rates, which are distinct from Pro, Max, and Ultra plan pricing.

To stay strictly inside your plan's allocation, decline the API credit option when it's presented, and let your usage period reset before you continue with Claude Code. The `/status` command shows how much allocation remains. Usage credits are a separate setting: if they're on, Claude Code can still use them, so turn them off in Settings > Usage to use only the plan.